**Troubleshooting: A Nightly Report Miscounts Failures in Claude Managed Agents**

**What you see.** A nightly job starts Claude Managed Agents sessions, which are stateful interactions with a pre-created agent, and then tallies outcomes from each session's status. Jobs that finished properly are listed as failed, jobs recovering from a retryable error trigger alerts, and the "errors" column is always zero.

**Background.** A session has exactly four statuses and follows the lifecycle `rescheduling -> running <-> idle -> terminated`. A new event takes the agent from `idle` to `running`, where it is actively doing work, and it drops back to `idle` once that work is done.

**Cause 1: counting `terminated` as failure.** This status says that the session has ended for good and can no longer be used. A session arrives there on completion as well as after an unrecoverable error. The status alone cannot separate those outcomes, so fetch the session before classifying it.

**Cause 2: treating `rescheduling` as final.** A session shows this status after a retryable error. It is being scheduled again and is ready for the orchestration system to pick it up. Do not record it as a finished job.

**Cause 3: looking for an error status.** No such status value exists. Errors are delivered as `session.error` events in the session's event stream, and a report that reads only the status field will never see them.

**Fix.** Count errors from `session.error` events, leave `rescheduling` sessions out of the final tally, and fetch every `terminated` session to learn whether it completed or failed.